AI-first retailers, as Anthropic's Enterprise AI Transformation Guide for Retail describes them, deliver hyper-personalized shopping that feels like having a personal stylist, even in mass-market contexts. According to the guide, they can identify trends before competitors, which improves the odds of getting the right products to the right stores weeks earlier. They avoid the "out of stock" frustrations that drive customers to competitors, give more consistent, high-quality service across every channel and touchpoint, and make data-driven decisions in real time rather than relying on last week's reports.